**Read the tunnel's page first: four markings that steer a Claude Enterprise MCP tunnel compromise response**

Several steps in the response to a compromised MCP tunnel depend on what the tunnel's page displayed, so the Owner should look at it before archiving.

1. **A Beta badge, a Beta token, or no Connect tokens section.** Run the response for a research preview tunnel first, then the compromise response. If the research preview steps are what directed you to the compromise response, do not repeat them.

2. **A Tunnel token.** Organizations without access to MCP tunnels see this in place of a banner or **Beta token**. Test what the page lets you do with it. A token whose value you can show maps to the steps for "This is a beta tunnel." A token that offers rotation only maps to the steps for a **Beta token**.

3. **The banner "This is a beta tunnel."** Skip token revocation. For every other tunnel, archiving revokes nothing: set **Status** to **All** on the **Tunnels** page, open the archived tunnel, revoke each token listed under **Setup tokens** and **Connect tokens**, and let the engineer who runs the stack know about any failure.

4. **"Use connect tokens for this tunnel," or a Beta token.** When a cluster or host could be exposed, check each tunnel after archiving and before continuing. Where that check involves a tunnel on a release before 3.0.0, ask your Anthropic account team for it, and leave all certificates unrevoked until then.

One further case requires the same check regardless of markings: an Owner's account could also be compromised. Secure the account, then check each tunnel.